The director of a tenants' association is being urged to launch a chatbot and wonders whether her members even want one. She looks for an organization that asked first. The National Domestic Workers Alliance (NDWA) did so before building Ask Aya, its AI support tool built on Claude. According to Anthropic's case study, NDWA asked 1,000 workers what problem to solve and whether AI should be involved at all. "We weren't even sure it was going to be AI in the beginning," said president and co-founder Ai-jen Poo. In 2024, members of NDWA's home care council traveled to San Francisco to meet with technology companies. They brought their findings back to a national assembly, which ratified a set of core principles for the tool.